The `date-and-load.md` reference in the `quote-build` skill of Anthropic's Claude for Manufacturing plugin argues that "A price that is right and a date that is wrong is a bad quote." Its reason is that the date is frequently what the customer actually cares about. It also says that quoting a date the shop cannot hit loses a customer twice: first when the job is late, and again when the customer remembers it during the next RFQ (request for quote).